**Q: Python SDK, Claude API: how do I publish a new version of a custom Agent Skill and run that exact one?**

Call `client.skills.versions.create` with the Skill's ID and its full directory, using the `files_from_dir` helper from `anthropic.lib`. The returned object's `id` goes into the `version` field of the Skill's entry in `container`. Skills run through the code execution tool, so include it in `tools`.

```python
from anthropic.lib import files_from_dir

client = anthropic.Anthropic()

new_version = client.skills.versions.create(
    skill_id="skill_01AbCdEfGhIjKlMnOpQrStUv",
    files=files_from_dir("financial_skill"),
)

response = client.messages.create(
    model="claude-opus-5-6",
    max_tokens=4096,
    container={
        "skills": [
            {
                "type": "custom",
                "skill_id": "skill_01AbCdEfGhIjKlMnOpQrStUv",
                "version": new_version.id,
            }
        ]
    },
    messages=[{"role": "user", "content": "Use updated Skill"}],
    tools=[{"type": "code_execution_20250825", "name": "code_execution"}],
)
```